To decide which members can use Claude Code, web search, chat, Claude Cowork, or unified Claude, an organization on the Claude Enterprise plan needs a way to define feature access. The same need applies to connectors it has added, Google Drive and Slack among them. Custom roles handle both: each one bundles permissions that allow or block these capabilities and connectors for members whose role is "Custom."